An engineer maintaining a warehouse-inventory assistant has just rewritten the code that saves eval transcripts. To test each edit he regenerates the whole results page and clicks through conversations looking for broken formatting, which is more work than he wants for a format question.

The full report viewer in the claude-api skill's eval hill-climbing workflow (`/claude-api hillclimb`) has a flag for this. Adding `--check` flags the common trace-format mistakes without rendering the report; traces are the saved transcripts of each eval case.

```
node shared/evals/report/build-report.mjs <flow> --check
```

Here `<flow>` stands for the hill-climbing flow being examined, and the script path is relative to the skill's base directory. `bun` works in place of `node`. The flag is a full-viewer feature, so it requires `build-report.mjs` on disk and is not part of the lite builder, `build-report-lite.mjs`.